**Q: We're about to add Managed Agents calls to a PHP service whose Claude client sets `anthropic-workspace-id` through `extraHeaders`. Our key covers several workspaces. Anything to change first?**

Yes, move that header out of the client's `extraHeaders`. In the Claude API PHP SDK, the Managed Agents methods and the tool runner send `extraHeaders` of their own, which replace the client's, so your workspace header would be dropped on those calls. A header set by middleware does reach both:

```php
use Anthropic\Client;
use Psr\Http\Message\RequestInterface;
use Psr\Http\Message\ResponseInterface;

$workspaceMiddleware = function (RequestInterface $request, callable $next): ResponseInterface {
    if (!$request->hasHeader('anthropic-workspace-id')) {
        $request = $request->withHeader('anthropic-workspace-id', 'wrkspc_...');
    }

    return $next($request);
};

$client = new Client(requestOptions: ['middleware' => [$workspaceMiddleware]]);
```

A `workspaceID:` passed on a call still takes precedence over the middleware's value.